**PUT on a single Sentry issue**

The Sentry issue update call is a PUT on the issue's path, according to the `sentry-api` skill reference in Anthropic's claude-tag-plugins repository:

```
PUT /api/0/organizations/{org}/issues/{issue_id}/
```

Its body can set `status` to `resolved`, `resolvedInNextRelease`, `unresolved` or `ignored`, and can carry `statusDetails`. The `assignedTo` field takes a user email or `team:<team_id>`, where the numeric team id comes from `GET /api/0/organizations/{org}/teams/`. Four booleans are also available: `hasSeen`, `isBookmarked`, `isSubscribed` and `isPublic`.